**Logging what each big job intends to do**

An astronomy club's observation-log tool occasionally launches large multi-agent jobs, and the volunteer developer wants an activity feed entry the moment one begins, saying what it is and which stages it will go through. His workaround parses the agent's chat text for hints.

These jobs are workflow runs in Claude Managed Agents (beta, header `managed-agents-2026-04-01`), each the execution of a program that the agent wrote to run many agents. As a run starts, the `workflow_run.created` event on the session's event stream shows the run's name, description, and phases, which are its named stages. The feed can display those three items directly. Since no approval step comes before a run, this event also reveals a run nobody approved, and he can then ask the agent to stop it.